**How to index Claude Code compliance activities by the resource they affect**

These steps build a lookup from sessions and scan projects to their history, using the Compliance API.

**1. Request the types you need.** The `activity_types[]` parameter filters by type and cannot be combined with `exclude_activity_types[]`.

```
GET /v1/compliance/activities?activity_types[]=claude_code_security_scan_created
```

Continue paging until `has_more` is `false`.

**2. Index runner queue changes by session.** In `claude_code_runner_pool_session_queue_updated`, which logs an admin's change to a session's queue position in a self-hosted runner pool, use `session_id` (like "cse_01HX...") as the key. Avoid keying on `runner_pool_id` (like "ccpool_01HX..."), because it is optional and supplied when the pool is known. For the action `"requeued"`, also save the optional `excluded_runner_id` (like "ccrunner_01HX..."), the runner that the session was moved off.

**3. Index Claude Code Security activities by project.** Three useful types all carry `scan_project_id`:

- `claude_code_security_scan_created` marks the start of a scan. Store `scan_id`, the tagged ID of the created scan, under the project it belongs to.
- `claude_code_security_scan_project_member_updated` marks a grant, change or revocation of one person's access. Store `member_id` and `action`, which is `"member_added"`, `"member_removed"`, `"member_role_changed"` or `"unspecified"`.
- `claude_code_security_scan_project_updated` marks a state change to the project. Store `action`, which is `"created"`, `"migrated"`, `"archived"`, `"unarchived"`, `"paused"`, `"unpaused"`, `"resumed"`, `"billing_pause_lifted"`, `"settings_updated"` or `"unspecified"`.

**4. Group the results.** This Python helper takes activity dictionaries collected from each response's `data` array.

```python
from collections import defaultdict

def index_by(activities, field):
    index = defaultdict(list)
    for activity in activities:
        if field in activity:
            index[activity[field]].append(activity)
    return index
```

Call it with `"session_id"` for step 2 and `"scan_project_id"` for step 3.